Dmitri, an admin at a contract research firm, blocked staff from importing their old Claude Science app projects into the firm's Claude account. He assumed this pinned the projects in place. Then a chemist mentioned she also belongs to a university group's organization and wondered whether she could add the same projects there.

Dmitri's setting doesn't govern that. Turning off **Allow members to add previous Claude Science app work** prevents members from adding work to his own organization only. It doesn't stop them from adding the firm's Claude Science app work to another organization or account they use. Once such a copy exists, it follows the other organization's or account's settings, not the firm's. Separately, some organizations' work can't be added to another organization, but that limit doesn't come from this toggle, so Dmitri shouldn't treat the toggle as a lock on where copies go.